The fhir skill in the Claude for Healthcare plugin connects to a hospital's FHIR R4 server, pulls a patient's clinical data and notes, and extracts structured findings. The servers it names are Epic, Oracle Health/Cerner, MEDITECH, athenahealth, or any SMART-on-FHIR endpoint. A separate skill, fhir-developer, serves builders instead: it is a FHIR API development guide for building healthcare endpoints. Both are in the anthropics/healthcare repository.